Asking Claude a question about company documents without naming the particular files is possible on the Claude Enterprise plan through what Anthropic calls "secure retrieval augmented generation techniques." With them, Claude searches the organization's whole set of documents for what it needs. Anthropic's claim, made on April 15, 2025, is that the data stays under the organization's control with enterprise-grade security. The feature that provides this is Google Docs cataloging.